Mei, a backend developer, moved her team's plugin list out of a repository and straight into Claude Code settings. She copied the entries unchanged, including ones that located a plugin with a path like `./plugins/formatter`.

Those entries need rewriting. Her list is now the `plugins` field of a `settings` marketplace source, an inline catalog with no hosted file. A relative path there has no repository to resolve against, so each item's `source` must be written as an object type. For a plugin on GitHub, that is the `github` plugin source, whose fields are `repo`, `ref`, and `sha`.

She should also compare her entries with the keys an inline item takes in Claude Code: `name`, `source`, `description`, `version`, `strict`, `engines`, `headers`, and `headersHelper`.